**Is `name` required for reseller profiles?**

*We resell Claude access and don't always know the customer company's name. I thought `name` was mandatory for `passthrough` user profiles. Are we stuck?*

No. On the Claude API's beta Create User Profile endpoint (`POST /v1/user_profiles`), `name` is optional for all profiles, whichever `access_type` they have. When you do send it, it holds the real-world name of the company or individual that the profile represents, in 1 to 255 characters. A `passthrough` profile identifies a company your platform resells Claude access to, and there `name` is that company's name where it is known.

```json
{"access_type": "passthrough", "name": "Example Corp"}
```

If you don't know the name, create the profile without it.